**Finance always says my cost numbers don't match theirs. Can Claude Cowork use their data for the anomaly report?**

That is the job of the Snowflake connector in Claude Cowork's cloud cost anomaly workflow. Once you add it, Claude can query the cost-and-usage tables held in your warehouse. The anomaly report, which shows where the cloud bill jumped and who owns the fix, is then run against the very data Finance looks at. You connect Snowflake during setup, alongside Datadog and, if you want it, GitHub, and you decide what permissions and access the connector has.